**Q: Reviewing a pull request that sets up web fetch, code execution and tool search on the Claude API. There's no `anthropic-beta` header anywhere. Bug?**

The pull request is fine on that point. All three are server tools, meaning they run on Anthropic's infrastructure, and none needs a beta header. Web search belongs to the same group. Check the `type` strings against this list:

- Web search: `web_search_20260318`, `web_search_20260209`, `web_search_20250305`
- Web fetch: `web_fetch_20260318`, `web_fetch_20260309`, `web_fetch_20260209`, `web_fetch_20250910`
- Code execution: `code_execution_20260521`, `code_execution_20260120`, `code_execution_20250825`
- Tool search: `tool_search_tool_regex_20251119`, `tool_search_tool_bm25_20251119`

Do confirm the model, though. Supported models vary by tool and by tool version, so a header-free tool is not automatically available on every Claude model.